**Q: I keep most of my project plans in Smartsheet. Is there a way to just ask Claude about them instead of digging through sheets myself?**

Yes. The Claude marketplace on claude.com lists a Smartsheet connector, an integration that lets you analyze and manage Smartsheet data with Claude through conversation. Its listing gives two examples of what you can ask for: having Claude analyze project timelines, and having it create graphs that summarize the information in a sheet. Both are done by conversing with Claude. The listing's one-line description is "Analyze and manage Smartsheet data with Claude," and the page has an "Add to Claude" button.